Anthropic's article "Preparing your security program for AI-accelerated offense" sets a threshold for anyone who scans code and reports findings upstream, whether the code belongs to their own dependencies, open-source projects or vendor products. The rule reads: "A report should be sent only when a human has verified it and is willing to put their name on it." Anthropic notes that the quality of a vulnerability report determines whether anyone acts on it.